The secretary of a neighborhood association is organizing an online town hall and wants two board members to help run it. Her son, who maintains the association's scripts, wonders how to assign them and whether it can wait until the call is under way.

It cannot wait: the Meeting Automation guide in the Zoom plugin, a partner-built Claude plugin in Anthropic's knowledge-work-plugins repository, notes that co-hosts must be set before the meeting starts. The guide adds them by patching `/v2/meetings/{meetingId}` with `settings.alternative_hosts`, a list of email addresses joined by semicolons, and `alternative_hosts_email_notification: true`.

```javascript
async function addCoHosts(meetingId, emails) {
  // Co-hosts must be set before meeting starts
  await axios.patch(
    `https://api.zoom.us/v2/meetings/${meetingId}`,
    {
      settings: {
        alternative_hosts: emails.join(';'),
        alternative_hosts_email_notification: true
      }
    },
    { headers: { 'Authorization': `Bearer ${accessToken}` }}
  );
}
```

He passes both board members' addresses in the `emails` array and runs the function ahead of the start time.